**Searching Slack from Claude**

Searching Slack from Claude is spread over four separate tools. For users there is `slack_search_users`, and for channels there is `slack_search_channels`. A further pair differs in the scope written into the name: `slack_search_public` and `slack_search_public_and_private`. These four search tools belong to the Slack connector for Claude, whose listing in the Claude marketplace on claude.com names 11 tools in total.